"We aren't in Enterprise Frontier Safeguards, so I suppose using our own encryption key is off the table," writes the lead developer of a translation tool for restaurant menus. That conclusion is mistaken. A customer-managed key (CMEK), which lets Anthropic encrypt Claude Platform data with a key kept in the company's AWS KMS, Google Cloud KMS, or Azure Key Vault, doesn't depend on Enterprise Frontier Safeguards (EFS). Without EFS, the company can ask its Anthropic account team for CMEK access, or it can apply for Enterprise Data Controls. An organization that does use EFS, which is in beta, takes a different route: it gets access by following the "Get access" part of the EFS setup on Claude Platform. Whichever path the menu team takes, an Organization Admin is needed to attach the key afterward.